Developers who want a rich-text editor in a JavaScript project, and who have chosen CKEditor 5 for the role, need to install it, configure it and connect it to the rest of their code. Help with those three jobs, whether the free or the premium edition is in use, is what a plugin for Claude offers. It is named simply CKEditor and appears in the Claude plugin marketplace on claude.com.